Chat surfaces stack attachments newest-first, so the file attached last appears on top. To put the teacher plan in that top position, Claude is told to attach `teacher_plan.docx` after the three group worksheets, with all four Word documents handed to the teacher together. Both the ordering rule and its reasoning come from the Word path of k12-lesson-differentiation, Anthropic's lesson-tiering skill in the anthropics/k12-teacher-skills GitHub repository.